An operator running invoice-matching agents on self-hosted Claude Managed Agents on Kubernetes notices that the outbound proxy's 825-day certificate is close to expiry. The private key file, `egress-ca.key`, was deleted after installation, as instructed.

The old file isn't required. Renewing the egress gateway's certificate means repeating the whole installation step that creates the certificate authority and the gateway key, which generates both again. Do it while no session runs.

One edit is needed: append `--dry-run=client -o yaml | kubectl apply -f -` to each of the four lines that run `kubectl create`. The first becomes:

```bash
kubectl -n cma create secret tls cma-egress-ca --cert=egress-ca.crt --key=egress-ca.key --dry-run=client -o yaml | kubectl apply -f -
```

The other three create the `cma-egress-ca` ConfigMap and the two `cma-egress-gateway-key` Secrets. Delete the new `egress-ca.key` as that step directs, then restart the servers and the gateway.